The "Sign in with Claude" or "Continue with Claude" button on an app's own site starts a sign-in with a Claude account, a feature in beta that not every app offers. After clicking it, the user logs in to Claude if asked and reaches an approval page. The email address at the bottom shows which account is in use, and "Switch account" changes it. The user reviews what the app is asking for and clicks "Authorize," then returns to the app, which may have sign-up steps of its own to finish.